**Telling an agent when to launch a run, and seeing it happen**

Guidance about when to start a workflow run belongs in the agent's system prompt, and progress shows up as `workflow_run.*` events on the event stream of the Claude Managed Agents session. A workflow run is the server's background execution of a program the agent wrote to run many agents. The feature must be switched on first, with the beta header `managed-agents-2026-04-01` and this value in the agent's `multiagent` field:

```json
{"type": "multiagent_20261001", "workflows": {"type": "enabled"}}
```

That configuration enables dynamic workflows, a beta that launched on October 9, 2026.